# Practice problems: running a live Linked billing app

In each problem, the app is **Active** and uses Linked billing, the Claude Platform OAuth beta feature for billing Claude API requests to customers who link their organizations. The developer's organization doesn't have invoiced billing.

**1. You change only the app's name. Does the Claude Console ask you to prove a domain?**
No. That prompt follows only a change to the homepage or a redirect URI. The name change still goes to review.

**2. You add a redirect URI on `example.net`, and the homepage is on `example.com`. Is that allowed, and what gets checked?**
It's allowed if your organization proves each domain. The Console checks all of the app's domains, including those you left alone, and names every one that no proven domain of your organization covers.

**3. You add the TXT record for `example.net` and click Check, but it reads Not proven. What next?**
The DNS change has yet to take effect. Close the dialog box and make the same edit later. Until the record expires, the Console hands you the same one.

**4. A customer linking the live app wants no monthly spend cap. Can they do that?**
Yes. The amount field is empty at first, and they can choose **Continue without a limit**. A customer who sets a cap faces no practical maximum and can remove it in the Console.

**5. You delete the app. Who tells the customers, and what breaks?**
You tell them, beforehand, because Anthropic doesn't email them. All customers are unlinked, requests billed to them are refused, OAuth tokens are revoked, and the client ID stops working. The deletion can't be reversed.